**Worked example: budgeting a 36-second promo with QuickDesign**

Suppose a three-act promo of roughly 36 seconds is to be made with the UGC video pipeline of the QuickDesign skill, which renders each segment with Seedance 2.0 reference-to-video (R2V, `seedance-2.0-r2v`).

*Splitting the script.* Three acts become three segments. The pipeline warns against putting more than 30 words into one Seedance segment, since the pacing then collapses to "chipmunk speed", so each act's spoken lines have to stay at or under that count.

*Estimating credits.* The pipeline document gives figures for two styles. Angle-cut style, which uses edited reference images, takes 3 R2V calls and 2 image edits and comes to about 1500 credits. Single-ref style, which reuses one source image, takes 3 R2V calls with no image edits and comes to about 1450 credits.

*Estimating time.* Segment 1 runs alone, because the other two depend on its audio. Once that audio is extracted, Segments 2 and 3 are independent and render in parallel. Wall time is roughly Segment 1's time, plus the longer parallel segment, plus concatenation, or about 6-8 minutes for 36 seconds of output by the document's estimate.

*Carrying the voice.* Segments 2 and 3 each receive Segment 1's audio:

```bash
quickdesign video generate \
  --provider seedance \
  --reference-image <segN-ref.png> \
  --reference-audio <seg1-audio.mp3> \
  --aspect-ratio 9:16 --duration <Ns> --resolution 1080p \
  --wait -o <segN.mp4> \
  -p '<@Image1 + action + dialogue + no-music + no-subs + 9:16>'
```

The `--reference-audio` flag is mandatory on multi-segment videos. Without it, the document says, Seedance 2.0 chooses a different voice on each call and the cuts sound like 2-3 different people.